When an iOS app using the Zoom Video SDK renders remote state during a session, it should build that view from events. Specifically, the callbacks about participants and the callbacks about media are to be treated as authoritative, the source of truth for the app. This guidance appears in the iOS Video SDK lifecycle guide within the Zoom plugin, a partner-built Claude plugin kept in Anthropic's knowledge-work-plugins GitHub repository, where it follows the step that starts local media.